**Q: Protecting agent configurations sounds like a big new project for our platform team. Do we need to start from nothing, and is a config file really worth that much care?**

Probably not from nothing, and yes, it is worth the care. Anthropic's "Zero Trust for AI agents" guide calls configuration integrity one of the more straightforward controls to implement, because most organizations already have the building blocks in place. Version control, code review and CI/CD pipelines apply to agent configurations the same way they apply to application code. The key, the guide says, is treating agent configurations with the same rigor as code. Its reason is that a modified configuration can be just as damaging as a code vulnerability but is often easier to exploit.